Leaving the policy off a wrapped tool does not make it ask-first. In Claude Managed Agents (beta), an MCP (Model Context Protocol) tool that you redeclare as a `custom` tool follows the custom-tool default of `always_allow`, while the MCP toolset defaults to `always_ask`. A converter that copies only the name, description and schema therefore produces tools under `always_allow`. The fix is to add `permission_policy` to every entry. Java and PHP spell the field `permissionPolicy`, and C# and Go spell it `PermissionPolicy`.